`/competitor-channels` is a command included in the Windsor.ai for YouTube & Video plugin for Claude. It compares public YouTube channels that the user follows in Windsor.ai, such as competitors. The comparison covers subscribers, total views and the videos those channels published recently. Its exact form is:

```
/competitor-channels
```